When a marina's berth-booking agent fails on a boat owner's photo in its main conversation, the backend writes off every pending availability check. The checks later finish anyway.

The agent runs on Claude Managed Agents (beta, header `managed-agents-2026-04-01`) with async tools, and those checks are scripts: background work that acts through calls. On the primary thread, an error about an image, a document, a URL or a file is a stop, not an error that ends scripts. The same is true of the two documented causes of `model_request_failed_error`, because each is an `exhausted` error from a model request, meaning a `session.error` event whose `retry_status` has the type `exhausted`.

After an `exhausted` error from a model request, new calls can run and the next message leaves scripts open. To end them, interrupt the agent. A subagent's thread differs: there, content that the Messages API can't accept ends the scripts.